The `skills` option on `query()` in the Claude Agent SDK controls which skills the main agent can invoke. It accepts three forms: the string `"all"`, a list of skill names, or an empty list `[]`, which disables every skill. One interaction needs care. When a `tools` list is passed as well, that list has to include `"Skill"`, or Claude lacks the tool it uses to invoke skills.

```python
from claude_agent_sdk import ClaudeAgentOptions

options = ClaudeAgentOptions(
    setting_sources=["project"],
    skills=[],  # disables all skills
)
```